The `pause_turn` value of `stop_reason` can appear in a Claude Messages API response when server tools, such as web search or code execution, are in use and the server-side sampling loop hits its iteration limit, which defaults to 10. To proceed, add the paused content to the conversation unchanged and resend the request with the same `tools`. Send back the container ID if the response has a `container`. A request that enables Resumable Messages (beta) continues with its resumption token instead.

```python
if response.stop_reason == "pause_turn":
    messages.append({"role": "assistant", "content": response.content})
    response = client.messages.create(
        model="claude-opus-5-6",
        max_tokens=4096,
        messages=messages,
        tools=tools,
    )
```